**`gen_ai.tool.call.id` as a join key**

`gen_ai.tool.call.id` is an attribute on the tool span in OpenTelemetry traces of the Claude Python SDK tool runner, and it links three spans. Its value is a `toolu_` ID such as `toolu_01Fco8q4hEyZ4QFHvejscxZP`. The same ID is on the `tool_call` part in the previous request's output and on the `tool_call_response` part in the next request's input. Those parts live in `gen_ai.output.messages` and `gen_ai.input.messages`, which are recorded in content mode. SDK tracing is in beta, and attribute names can change between versions.